**Q: Model missing from the picker in Claude Desktop. My coworker sees it and I don't. Claude for Government. Why?**

Compare your app versions first. Claude for Government release 2026.09.22.1 changed the model picker in Claude Desktop, the list where you choose which model to use. After that change, a model that needs a newer version of the app does not appear in the picker until the app is updated. If your coworker runs a newer Claude Desktop than you do and the model requires that newer version, the model stays hidden on your computer. Updating Claude Desktop removes that reason for it being hidden.